**Q: The setup container for my Claude Enterprise MCP tunnel printed some logs and exited. How can I tell whether it worked?**

Look at the end of the log. A good run of the setup component finishes with this line:

```
init completed successfully
```

That holds for both the "Setup token" option and the "Your own CA" (certificate authority) option on Docker Compose. In both, you run setup from the deployment directory, the one that holds `docker-compose.yaml` and `data/`.

When the line is missing, setup didn't pass, and you need to correct the setup error. If you're using a setup token, keep the `data/` directory as it is and run the same command again once the error is corrected.